Consider a research agent on Claude Managed Agents (beta) that has to read pages from the web while its environment uses `limited` networking. Enabling web search and web fetch on the agent is not sufficient. Although these tools execute outside the sandbox, an environment with no hosts listed gives them nothing: no search results and no pages. The fix belongs in the environment, where the required hosts go into the list called `allowed_hosts`.